`/review-commerce-agent` is the command in commerce-builder, the Claude Code plugin from Anthropic's anthropics/commerce-agents repository, meant for an agent the user already runs. It first maps that agent. It then compares the agent with the repository's reference row by row. Finally it converts rows, and the ones it converts are those the user picks from the comparison.